Moving ad money toward what converts, managing bids and pacing budgets are among the optimization jobs claimed for a paid media plugin on the Claude marketplace. The same set of jobs includes researching keywords and match types, harvesting the search terms that convert, and pruning negative keywords, placements and ASINs (Amazon product identifiers) that drain budget. These claims are made in the listing for the Adspirer Ads & Performance Marketing Agent.